**Coming back to a parked task and finding nothing to resume**

Data analyst Wen sends a Claude Code session to the background with `/background`, and it stops almost immediately. When she attaches later, she sees:

```text
This session has no saved transcript — it was stopped before its first response finished. If it was backgrounded from another conversation, that one is still intact; `claude respawn <id>` starts this one fresh.
```

Claude Code shows this message when you attach to a session that you moved to the background with `←` or `/background`, and it stopped before running a turn of its own. Claude Code also couldn't find the conversation that the session was moved from, so there is nothing to resume.

The message notes that if the session was backgrounded from another conversation, that conversation is still intact. To start the stopped session fresh, Wen runs `claude respawn <id>` with the ID from the message.